**How do I know which user is asking for usage data?**

*Writing the `GET /api/oauth/usage` handler on our LLM gateway for Claude Desktop. Which header identifies the user? And do my custom headers arrive?*

Read the `Authorization` header. Claude Desktop puts the user's credential there as `Authorization: Bearer`, and your handler should answer with that user's limits.

The headers you configured for the gateway come along on this usage request only in Claude Desktop 19.56994.0 or later. If your handler depends on one of them, make sure devices are on that version.

Keep in mind that the request isn't made for every authentication method. Claude Desktop doesn't request limits at all when users connect with a static API key or the `x-api-key` auth scheme.